# How to control telemetry, checks and plugin updates from Code sessions

These steps are for administrators of Claude Desktop on 3P. Each key below is passed by the app straight to the Claude Code process behind a Code session.

1. **Send observability data to your collector.** Set `otlpEndpoint`, `otlpProtocol`, `otlpHeaders` and `otlpResourceAttributes`. Claude Code's OpenTelemetry metrics and logs are then routed to the collector that your organization runs.

2. **Stop reporting to Anthropic.** `disableEssentialTelemetry` and `disableNonessentialTelemetry` switch off Claude Code's crash reporting and usage telemetry to Anthropic, matching their effect in the Claude tab. Plan for a side effect: `disableNonessentialTelemetry` also ends automatic plugin updates in local Code sessions, unless a user sets `FORCE_AUTOUPDATE_PLUGINS`, a Claude Code variable.

3. **Freeze plugin updates.** `disableAutoUpdates` stops automatic plugin updates in local Code sessions, and the same `FORCE_AUTOUPDATE_PLUGINS` variable lets a user get around it. You do not need this key to stop the embedded Claude Code engine from updating itself. The engine never self-updates, whatever the key says, since the app's own updater manages its version.

4. **Turn off the Web Fetch domain check.** Claude Code's Web Fetch tool runs a domain check against `api.anthropic.com`, and `skipWebFetchPreflight` disables it. Before relying on the app key, look for a separately deployed Claude Code managed-settings file. If that file sets `skipWebFetchPreflight`, its setting prevails over the one in Claude Desktop.

Steps 2 and 3 overlap on plugins: either `disableNonessentialTelemetry` or `disableAutoUpdates` is enough to stop the automatic updates in local sessions.